**Runbook: tracing one request on Claude Platform on AWS**

Use this procedure when a single Claude request made through Claude Platform on AWS needs investigating.

1. **Collect both identifiers.** Responses on this platform carry two request IDs. `x-amzn-requestid` is the AWS request ID; it is the primary one and is indexed in CloudTrail. `request-id` is the Anthropic request ID, the secondary one, and its value looks like `req_018EeWyXxfu5pfWkrYcMdjWG`.

2. **Read the Anthropic ID.** After a successful call in the Python SDK, it sits on the top-level response object:

   ```python
   client_response_id = message._request_id
   ```

   Here `message` is the object that `client.messages.create(...)` returned. TypeScript uses the same `_request_id` name, and Rust has `request_id()`. If the call produced an error response, the identical value is in the `request_id` field of the error body.

3. **Read the AWS ID.** It is a response header, so go through the SDK's raw-response accessor, which gives access to headers. Python calls it `with_raw_response`, TypeScript `.withResponse()`, Java `.withRawResponse()`, C# `WithRawResponse`, Go `option.WithResponseInto()`, PHP `->raw`, and Rust `.with_response()`. The Ruby SDK reads headers through middleware.

4. **Pick up other headers the same way.** `anthropic-organization-id` and `anthropic-workspace-id` are available through that accessor, or through middleware in Ruby.

5. **Send each ID to the right place.** Search CloudTrail with the `x-amzn-requestid` value. Put the `request-id` value in an Anthropic support ticket, because a ticket that names the exact request can be resolved more quickly.